**My Python `chat` helper for Claude on Bedrock returns the text and the content parts as separate values. Now I'm adding multi-turn tool use. What should it hand back?**

Return a single dictionary with three things: the content parts of Claude's response, the stop reason that says why Claude stopped generating, and the combined text.

```python
def chat(messages, tools=None, system=None, **kwargs):
    # ... existing code ...

    return {
        "parts": parts,
        "stop_reason": response["stopReason"],
        "text": "\n".join([p["text"] for p in parts if "text" in p])
    }
```

Here `response` is what Amazon Bedrock returned and `parts` holds its content parts, both set by your existing request code. A conversation loop then uses each key: `"parts"` goes into the message history and to your tool runner, `"stop_reason"` decides whether to run tools, and `"text"` is what you print.